**Plain literal or `BetaFallbackParam`? Writing a null fallback speed**

Retrying a refused Claude fast mode request at standard speed through client-side fallback calls for a null `speed` on the fallback entry. Python and TypeScript express the entry as a literal: `{"model": model, "speed": None}` and `{ model, speed: null }` respectively. C# and PHP build it with the `BetaFallbackParam` class instead. The C# SDK uses an object initializer, `new BetaFallbackParam(model) { Speed = null }`, while the PHP SDK chains a method call, `BetaFallbackParam::with(model: $model)->withSpeed(null)`.